Aisha's Java test already connects to her weather server. Now she wants to see what the server offers, fetch New York's alerts and end the session cleanly. A synchronous Java `McpClient`, the client for the Model Context Protocol (MCP), has a method for each step. Against the Spring AI Java weather server (protocol version 2025-11-25), with `stdioTransport` being her `StdioClientTransport`:

```java
var mcpClient = McpClient.sync(stdioTransport).build();
mcpClient.initialize();

ListToolsResult toolsList = mcpClient.listTools();

CallToolResult alert = mcpClient.callTool(
  new CallToolRequest("getAlerts", Map.of("state", "NY")));

mcpClient.closeGracefully();
```

Once `initialize()` has run, `listTools()` returns a `ListToolsResult`. `callTool` takes a `CallToolRequest` built from a tool name and a map of arguments, here the two-letter state code, and returns a `CallToolResult`. The final call, `closeGracefully()`, shuts the client down.